**Q: We're about to roll out the example Bash sandboxing policy for Claude Code. Will our iOS developers lose the Simulator tools in the desktop app?**

They might. Anthropic's example managed-settings policy for Bash sandboxing, which has the operating system limit where Claude's shell commands write and which hosts they reach, can also switch off Claude's iOS Simulator tools on Claude Desktop v5.1231.0 or later. Whether that happens depends on where you deploy the policy.

If your developers rely on those tools, set `allowMobileSimulatorToolsOutsideSandbox` to `true`. Be aware of the trade-off the key's name hints at: any build or app that Claude launches with the Simulator tools runs outside the sandbox.